Before Claude uses the Zoom plugin's bundled MCP servers, the user exports a bearer token for each Zoom surface that Claude should work with. Two kinds of token are involved. A Zoom user OAuth access token goes into both `ZOOM_MCP_ACCESS_TOKEN` and `ZOOM_WHITEBOARD_MCP_ACCESS_TOKEN`. A Zoom Docs MCP access token goes into the remaining variable, `ZOOM_DOCS_MCP_ACCESS_TOKEN`. With placeholder values, the shell commands are:

```bash
export ZOOM_MCP_ACCESS_TOKEN="your_zoom_user_oauth_access_token"
export ZOOM_WHITEBOARD_MCP_ACCESS_TOKEN="your_zoom_user_oauth_access_token"
export ZOOM_DOCS_MCP_ACCESS_TOKEN="your_zoom_docs_mcp_access_token"
```